**Setting up tool search: which tools do I defer, and which stay loaded?**

One pattern is to leave the agent's own core tools always loaded and mark the larger catalog's definitions `defer_loading`, which puts them behind tool search instead of loading them up front. Anthropic tested that split on August 19, 2026, on Claude Sonnet 5 with prompt caching on. A 20-issue triage agent kept its two tools loaded and deferred the rest. Cost stayed between $0.55 USD and $0.56 USD per run at totals of 7, 17, 52, 102, 252 and 502 tools. At 502 tools that was about 45% below the $1.02 USD cost of loading everything. One limit applies: no run called the tool search tool or any deferred tool, so the numbers don't include the cost of searching.